**Wording a SOC 2 cleanup request**

A startup cofounder, Dev, wants his audit files named so that anyone can tell what each one is, but he isn't sure how to phrase the request. Claude Cowork in the Claude desktop app can do the work from a prompt like this one, once it has access to the folder:

```
I need to organize these documents for our SOC 2 audit:
- Rename files with clear titles showing document type,
  effective date, and which control area they cover
- Group by control category (Access Control, Change
  Management, Incident Response, etc.)
- Flag any control areas where we seem to have gaps
  in documentation

Our audit scope covers security, availability, and
confidentiality. The audit period is January through
December 2024.
```

The three bullets ask for renaming, grouping and gap flagging. The last lines state the audit scope and the audit period, which Dev replaces with his own. Claude needs the scope or control framework to categorize documents against it.